**Which `anthropic-*` headers does count_tokens take? Is the version one mandatory?**

The Claude API's token counting endpoint, `POST /v1/messages/count_tokens`, accepts three such headers, and every one of them is an optional string:

- `anthropic-version`
- `anthropic-user-profile-id`
- `anthropic-workspace-id`

So `anthropic-version` is not mandatory on this endpoint, and neither is the user profile header or the workspace header. When you do send one, it goes in as an ordinary HTTP header with a string value. In curl, the version header looks like this:

```bash
-H 'anthropic-version: 2026-10-21'
```